**Isn't Claude Platform on AWS just the new name for Claude on Amazon Bedrock?**

They are two different services. Amazon Bedrock is partner-operated, which means AWS runs the service. Its release schedules vary, it offers a subset of features, and its model IDs start with the `anthropic.` prefix. Claude Platform on AWS is operated by Anthropic and delivered through AWS infrastructure. Its API surface matches the first-party Claude API with same-day parity, apart from some per-feature exceptions, and it takes bare model IDs such as `claude-opus-5-6`. Both services exist side by side, so work out which one your code targets before you assume anything about available features or the format of a model ID.